**Git tells me lines added and removed, but I care about Claude tokens. How do I measure what my edit did relative to `HEAD`?**

Fetch both versions as strings, count each with the Anthropic Python SDK, and subtract. The Claude API's `count_tokens` endpoint is stateless, so each version needs its own call.

```python
from anthropic import Anthropic
import subprocess

client = Anthropic()
def count(text: str) -> int:
    return client.messages.count_tokens(
        model="claude-opus-5-6",
        messages=[{"role": "user", "content": text}],
    ).input_tokens

before = subprocess.check_output(["git", "show", "HEAD:CLAUDE.md"], text=True)
after = open("CLAUDE.md").read()
print(count(after) - count(before))
```

`before` holds the committed `CLAUDE.md` from `git show`, and `after` holds your working copy. A positive number means the edit added tokens; a negative one means it removed them. Use the model ID you'll run inference with in place of `claude-opus-5-6` if it differs.